A single weekend was enough to map one of a wireless carrier's most complex systems and to propose fixes for problems that its customers had recently run into. Anthropic described this one case in an article dated December 17, 2026. The carrier was T-Mobile, and the tool it used for both the mapping and the proposed fixes was Claude.